**Q: How many installs does PR Review Toolkit have?**

The claude.com marketplace listing for the PR Review Toolkit plugin showed 114,856 installs. That figure is the count that was displayed in the listing's "Installs" field. It applies to the plugin as a whole, which is a suite of six specialized agents for pull request reviews: Comment Analyzer, PR Test Analyzer, Silent Failure Hunter, Type Design Analyzer, Code Reviewer and Code Simplifier. The same marketplace page that carried the 114,856 figure also offered a "View source" link for the plugin's source.